A florist franchise fires off checks of Anthropic's signed access record for all its child organizations at the top of the hour, alongside its Activity Feed export, and some calls return `429`. The developer had assumed every child got a separate allowance. The Access Transparency transparency log endpoints (beta) share the Compliance API's rate limit, and that limit applies to each parent organization, so the franchise's log checks and other Compliance API calls count together.

On a `429`, read the `retry-after` header and honor it before sending the request again. A `503` needs different handling: it means the log is temporarily unavailable, and the request should be retried with backoff. Give the client one branch per status, and expect the standard Compliance API JSON error envelope as the body in both cases.